**Q: Registering an MCP server with Claude Code: which command, which arguments?**

Use `claude mcp add`. It takes two arguments, in this order:

1. The server name, which can be anything you want.
2. The command that starts your MCP (Model Context Protocol) server.

```bash
claude mcp add documents uv run main.py
```

Here `documents` is the chosen name, and `uv run main.py` is the start command. Stop any running Claude Code session before you run `claude mcp add`, and restart Claude Code afterward so that it connects to the server.